`CompactBeforeNextTurn(anthropic.BetaCompactionConfigUnionParam{})` is the call that compacts a conversation managed by the beta tool runner in the Claude API's Go SDK. Compaction here means that the history is replaced with a summary. The method's argument is an `anthropic.BetaCompactionConfigUnionParam{}` value, and the feature depends on `anthropic.AnthropicBetaCompact2026_09_04` being present in `Betas`.

```go
runner.CompactBeforeNextTurn(anthropic.BetaCompactionConfigUnionParam{})
```